Turning the tags, rows and topics found across a plant into one model that people and agents can reason over is the purpose that the Claude marketplace listing gives for Timebase Atlas. The listing says this is done through a knowledge graph, and it presents the product as the knowledge model for industrial data. The plugin's page is claude.com/marketplace/plugins/timebase-atlas.